A public health researcher has a table of national figures showing that countries with more of one thing also tend to have more of another. She wants to write that a person with more of the first will also have more of the second. The statistical-analysis skill in Anthropic's data plugin, in the anthropics/knowledge-work-plugins repository, names this mistake the ecological fallacy, which means assuming that a trend seen in aggregate data applies to individuals. The skill puts it this way: "Countries with higher X have higher Y" does NOT mean "individuals with higher X have higher Y". Her rows describe whole countries, and aggregate trends may not apply to the people inside them. She can report the pattern as a finding about countries, but the table alone does not establish the same link for individual people.